**Q: What's the pattern for a Claude Code mod pane with a text box on top and a deletable list under it?**

Handle `ui.render` for `Pane`, skip other panes with `return next(e)`, and get elements from `$.ui.resolve(e)`. Return a column `Box` holding an `Input` and one row `Box` per item, giving each row's `Button` its own `key`. Each callback changes the list, requests a redraw, and saves. In JavaScript:

```javascript
let notes = []

on('ui.render', { component: 'Pane' }, async ($, e, next) => {
  if (e.requestId !== 'notes') return next(e)
  const { Box, Text, Button, Input } = $.ui.resolve(e)
  const redraw = () => $.ui.invalidate('ui.render')

  return Box({
    flexDirection: 'column',
    children: [
      Input({
        key: 'new-note',
        label: 'Note',
        value: '',
        onSubmit: async (value) => {
          if (!value.trim()) return
          notes = [...notes, value.trim()]
          redraw()
          await $.store.set('notes', notes)
        },
      }),
      ...notes.map((note, i) =>
        Box({
          flexDirection: 'row',
          columnGap: 1,
          children: [
            Button({
              key: 'delete-' + i,
              label: 'x',
              plain: true,
              onPress: async () => {
                notes = notes.filter((_, j) => j !== i)
                redraw()
                await $.store.set('notes', notes)
              },
            }),
            Text({ children: [note] }),
          ],
        }),
      ),
    ],
  })
})
```

It draws in the pane opened with the id `notes`. It saves notes without loading them; read them in a `session.start` hook to restore them.